**The `multiagent_20261001` type and merged agent updates**

In Claude Managed Agents (beta, header `managed-agents-2026-04-01`), `multiagent_20261001` is a type for an agent's `multiagent` block, the configuration that lets the agent hand work to other agents. When the stored block has this type and an update to the agent also uses it, the API merges the update into the stored block. Any setting that the update omits keeps its stored value. The rule holds at the top of the block and also one level down, inside `subagents` or `workflows`.